**Q: How much Console clicking does it take to set up the self-hosted poller demos for Claude Managed Agents?**

There is one manual step. In the four poller demos in Anthropic's claude-quickstarts repository (`docker/`, `docker-memory/`, `archil/` and `openshell/`), the resources are files: the agent under `agents/`, the environment under `environments/`, and, in `docker-memory/`, the memory store under `memory_stores/`. One command creates them:

```
ant apply .
```

It records their IDs in `claude-lock.json`, which the scripts read. After you edit a file, running the command again updates the same resources. The manual step is the environment key, which you mint in the Console for the environment that `ant apply` created.